**An old setup guide that no longer matches**

Grace, a team lead, hands a new hire onboarding notes from spring 2025. They say to type `/allowed-tools`, to add entries to `.claude.json`, and to run `claude config` commands. The new hire reports that the steps do not match the installed Claude Code.

Claude Code 1.0.7 (June 2, 2025) changed all three things:

| Old notes | From 1.0.7 |
|---|---|
| `/allowed-tools` | Renamed to `/permissions` |
| `allowedTools` and `ignorePatterns` in `.claude.json` | Migrated to `settings.json` |
| `claude config` commands | Deprecated in favor of editing `settings.json` |

Grace rewrites the notes accordingly. The new hire opens `/permissions` for tool permissions and makes configuration changes by editing `settings.json` directly instead of running the deprecated commands.